**285 use cases, 98 implemented**

A count of 285 documented use cases, 98 of them fully implemented, is one of the headline results in an Anthropic customer case study. Every one of the company's 16 departments contributed to the total, and the case study says this breadth came with neither ungoverned sprawl nor compliance exposure. The company in question is Jamf, which manages and secures Apple devices and deployed Claude Enterprise across its workforce.